A routing service that sends each request to the current Haiku has to plan for responses that end in a refusal instead of a routing decision. Safety classifiers on Claude Haiku 5.5 can produce that outcome, and server-side fallback is not offered for this model. The signal to look for in the response is the field value `stop_reason: "refusal"`.